**Q: What happens if the context window fills up while Claude is partway through reasoning in a tool-using chat?**

The output is cut off at the limit, which is 1M or 200k tokens depending on the model. When that point falls inside the thinking block, the turn ends there and contains no text response.

Take a Claude API conversation on a model that strips previous thinking blocks, such as Claude Haiku 4.5 with its 200k window. After a tool cycle, the tools, messages, tool use and tool result all carry forward. The user writes again, Claude begins a new thinking block, and those thinking tokens count toward the window. If the remaining space runs out first, you receive truncated thinking and no answer text, so your code should handle that case.